A podcast producer records interviews over Zoom, and her engineer wants to pipe the live sound to an outside service that returns punctuated American English text as people talk.

The external speech-to-text example in the Zoom plugin's AI Integration guide (Anthropic's knowledge-work-plugins repository) does this with Deepgram, taking audio from RTMS, Zoom's real-time media access:

```javascript
const deepgram = new Deepgram(DEEPGRAM_KEY);
const transcriber = deepgram.transcription.live({
  punctuate: true,
  interim_results: true,
  language: 'en-US'
});

rtmsClient.on('audio', (audioChunk) => {
  transcriber.send(audioChunk);
});

transcriber.on('transcriptReceived', (data) => {
  const transcript = data.channel.alternatives[0].transcript;
  processTranscript(transcript);
});
```

The live transcriber is created with punctuation and interim results turned on and the language set to `en-US`. Every chunk from the RTMS `audio` event goes out through `transcriber.send()`. When `transcriptReceived` fires, the text is read from `data.channel.alternatives[0].transcript` and handed to `processTranscript()`.